# Questions about AWS KMS keys in the Claude Console on Claude Platform on AWS

**Which console do I use?**
Claude Platform on AWS uses the standard Claude Console at platform.claude.com. Sign in from the AWS Console, and the Claude Console scopes to your Claude Platform on AWS organization and displays **Account managed by AWS** at the bottom-left of its sidebar.

**Where is Encryption keys?**
It is a section of the Data retention page, at `platform.claude.com/data-controls/retention`. The section is visible while the dropdown menu at the top of that page is set to **Organization**.

**Who can register a key?**
Registering an AWS KMS key there takes the Claude Console Admin role.

**How does a registered key get attached to a workspace?**
Switch the same dropdown from **Organization** to the workspace. Then select the key under **Encryption key**.

**Do IAM actions apply to this section?**
Yes. Encryption keys reads and writes its data through the AWS gateway, where IAM actions for Claude Platform on AWS govern access.

**Which other pages are checked the same way?**
Files, Skills, and Batches go through the gateway. So do the Claude Managed Agents pages for Sessions, Environments, Credential vaults, Memory stores, and Webhooks. Two more go through it with an exception each. On Workspaces, spend limits take a different path. On Agents, the exception is the **Observability** tab, where an agent's session analytics appear.